Thirty guests are travelling by train to a wedding in India, and the planner has several things to settle: which station is near the venue, when a chosen train runs, where people can get food along the way, and whether the days around the ceremony look crowded. The RailCore connector, which answers Indian Railways questions in Claude, covers each of these.

RailCore gives a train's timetable, its food halts, the stations near a place, and how busy trains look around a date. The planner can start by asking for the stations near the venue, then request a train's timetable and food halts, and finally ask how busy trains look around the wedding date. The guests' tickets are booked on IRCTC, since RailCore cannot book or pay for them.